**Where uploaded skills sit before they reach Inventory**

Some skills that a Claude Team or Enterprise organization uploaded may not have moved into the Inventory tab yet. An Owner finds those in Organization settings > Plugins & skills, on a separate tab called Organization skills. An organization with no such skills won't see that tab, since it is shown only while at least some remain.